The 1-hour limit on sandboxes in self-hosted Claude Managed Agents (Kubernetes and Docker Compose) moves a turn to a new sandbox, and only part of the agent's work comes along. Files in `/workspace` are kept, including any that the interrupted tool call left behind. Files in `/tmp` are lost, as are unsaved changes to memory stores. Background commands are not restarted.